Tenant Restrictions, a network-level access control, affects how you configure a TLS-intercepting forward proxy for MCP tunnels in Claude Enterprise. If you use it, keep `api.anthropic.com` under interception, and include the organization that owns the tunnel in the Tenant Restrictions list. This applies both when the tunnel client is exempted and when all connections are inspected.